**Our deploy tooling injects everything as environment variables. Can the workspace ID for Anthropic's Go cloud clients come in that way, or must it be in code?**

An environment variable works, and so does the `WorkspaceID` field on the client's config struct. Two platform clients in the Anthropic Go SDK take a workspace ID, both are in beta, and each has its own variable name:

- Claude Platform on AWS: build the client with `anthropicaws.NewClient(ctx, cfg)`, where `cfg` is an `anthropicaws.ClientConfig`. The variable is `ANTHROPIC_AWS_WORKSPACE_ID`.
- Claude Models on Google Cloud (Anthropic managed): call `googlecloud.NewClient(ctx, cfg)` with a `googlecloud.ClientConfig`. The variable is `ANTHROPIC_GOOGLE_CLOUD_WORKSPACE_ID`.

The name `anthropicaws` is an import alias for `github.com/anthropics/anthropic-sdk-go/v2/aws`, while the Google client comes from `github.com/anthropics/anthropic-sdk-go/v2/googlecloud`.